**Three outcomes to handle after code execution in the Claude API**

A parser for code execution output from the Claude Messages API needs three branches. One covers a tool error (`code_execution_tool_result_error`). Another covers the ordinary result (`code_execution_result`). The last covers a result with standard output in encrypted form (`encrypted_code_execution_result`). Whichever shape arrives, it occupies the `content` field of a single outer block, next to a `tool_use_id`. That outer block appears in the response's `content` array with the type `code_execution_tool_result`.